**Finishing a translation after hitting the plan limit**

Marisol is a freelance translator on the Claude Pro plan. Two chapters from the end of a manuscript due tonight, she runs out of her plan's included usage, and waiting for a reset would cost her the deadline.

Usage credits fit her situation. They are available to individuals subscribed to the paid Claude plans Pro, Max, and Ultra. When she reaches one of her plan's included limits with usage credits enabled, she isn't blocked. Claude switches to pay-as-you-go, consumption-based pricing at standard API rates, and she continues without interruption.

To set this up, Marisol opens **Settings > Usage** in her Claude account, turns on the toggle in the **Usage credits** section, and buys credits to cover usage beyond her plan. Those charges are separate from her subscription.